**Testing re-login with Claude: I signed in twice as the same person. The first refresh token died right away, but the first access token lived a little longer. Bug?**

That timing is expected. In signing in with Claude, currently a Beta Service, a new sign-in can end the tokens from an earlier one when both sign-ins include `offline_access` and request only sign-in scopes (`openid`, `email`, `profile`, `offline_access`).

The two tokens stop on different schedules. The earlier refresh token stops working at the code exchange, the step where your app trades the new authorization code for tokens. The earlier access token stops within a few minutes.

Device doesn't matter here: tokens that the person got on a laptop can end because they signed in again on a second machine.